# Handoff note: blocked renewal, end date approaching

*An illustrative note between two members who can attest on the Security posture page in claude.ai.*

Tomás, here is where things stand while I am away.

**The problem.** I wanted to renew one attestation (the value we saved on a control) before its end date. Every attestation shows "This attestation may have a comment that couldn't be loaded," and I cannot click **Attest**.

**What I tried.** I reloaded, and the message stayed. Mei, who can also attest, gets it too. That suggests the problem is not limited to my page load. The page loads all of an organization's comments together, so one stored comment that cannot load produces this message for everyone, and a reload might not end it. The page does not say which comment is at fault. Had the failure been mine alone, Mei might have loaded the page without the message.

**What I did next.** I contacted our Anthropic account team, which is the step to take when the message outlasts a reload.

**While we wait:**

- Please leave the attestation uncleared. Clearing irreversibly deletes any comment on it and might not remove the message.
- Keeping the same value does not help. The block is deliberate, meant to protect a comment we cannot see, and it treats a renewal like a changed value.
- The Activity Feed will show nothing about this, because refused saves are not recorded. The attestation itself is unchanged.
- The end date has not moved. If it arrives first, the attestation ends, and Anthropic keeps storing it with its comment. The refusal will not lift just because the date passed.